# How to add keyboard tools to a mouse-only TypeScript driver

Suppose a desktop driver built on `BetaAbstractComputerToolset20260801`, the beta computer toolset class in the Anthropic TypeScript SDK, already takes screenshots and clicks. These steps let it type and press keys as well. `this.display` is your own desktop wrapper.

**1. Add the two tools as class methods.** Arrow-function fields are not the way to define tools. The method for the `type` tool is spelled `type_`, with a trailing underscore.

```typescript
protected override async type_(
  ctx: BetaToolsetCallContext,
  input: BetaComputerTypeInput
): Promise<void> {
  await this.display.type(input.text);
}

protected override async key(
  ctx: BetaToolsetCallContext,
  input: BetaComputerKeyInput
): Promise<void> {
  await this.display.press(input.text, input.repeat ?? 1);
}
```

`repeat` is optional, so `?? 1` supplies a single press when it is absent.

**2. Keep the meanings of `text` apart.** `type_` enters `input.text` as text, and `key` presses it. In a `BetaComputerLeftClickInput`, `text` names a modifier held during the click, such as `"shift"`. That input's `coordinate` is `[x, y]`, or null or undefined for a click at the cursor, and a `left_click` that returns nothing is reported to Claude as "Clicked."

**3. Supply `confirm`.** Once `type`, `key` or `hold_key` is implemented, the constructor raises a configuration error without this callback, unless `configs` switches those tools off.

```typescript
const desktop = new MyDesktop(display, {
  confirm: (ctx) => askUser(`Allow the "${ctx.member}" tool?`)
});
```

`askUser` is a function you write, and `ctx.member` is the name of the tool being called. This version asks a person about every call, including screenshots and clicks, not only keyboard calls.

**4. Test on a throwaway machine.** Read the computer toolset's safety steps before pointing the driver at anything else. They begin with isolating the desktop in a dedicated, minimal-privilege container or VM for each session.